# Self-Check: True or False on Claude Managed Agents

Claude Managed Agents runs an agent inside a hosted sandbox called an environment; each run is a session. The `ant` CLI command `ant apply` creates agents and environments from definition files. Judge each statement before reading the answer.

**1. `ant apply .` is a harmless shortcut for applying your own files.**
False. A directory argument gets walked, and anything resource-shaped inside is created too, such as `skills/*/SKILL.md` or `agents/*.md` belonging to a Claude Code plugin. List each file. Start with `ant apply --dry-run -v <files>`, which displays every planned field without changing anything, then run `ant apply <files>`, which prompts first and can be repeated after edits to update.

**2. A coding agent whose `ant apply` printed a plan and exited should retry with `--yes`.**
False. Printing and exiting is the normal behavior when there is no terminal. The flag stands for the user's consent, so it is added only after the user has seen the dry-run plan and said to proceed.

**3. A successful `sessions.create()` proves that the agent's integrations work.**
False. The call returns a 400 when `limited` networking blocks an MCP server host of the agent. A bad credential passes unnoticed until first use, and so does a blocked host that only sandbox code contacts at run time.

**4. In a scheduled session, a tool call marked `evaluated_permission: ask` can wait forever.**
True. Nobody is streaming a session started by a schedule. A handler for the `session.status_idled` webhook, whose URL is registered in Console, should list the events and send `user.tool_confirmation`, denying unless the user gave a rule.

**5. That webhook is enough on its own.**
False when async tools are enabled, since it might not come. A timer should also list the events of `running` sessions and answer each paused call once.